The ElevenLabs plugin for Claude supports reviewing how ElevenAgents voice and chat agents are being used. From the chat, a user can review conversations, read transcripts and explore the topics that the agents handle. The plugin also lets the user estimate LLM (large language model) usage and cost before making changes. Among the tools in its Claude marketplace listing is `agents_calculate_llm_usage`.